Two details are worth looking up after claiming a Claude Max, Ultra, or Team plan's API credits: the amount and the date on which it expires. The Claude Console shows both under **Promotional credits** on the Billing page, `platform.claude.com/spending/billing`. Requests intended to draw on the credits belong in the linked organization, since that's where the credits arrive.